Work that a dream wrote before it stopped early is still available to read. Suppose a Claude Managed Agents dream, the research-preview job that produces a reorganized copy of agent memory, errors out partway through its transcripts. Its output memory store stays in place with partial contents, which shows how far the curation got. An unneeded leftover store is cleaned up through the Memory Stores API. This behavior applies to a dream whose `status` is `failed` and equally to one whose `status` is `canceled`.